Egress gateway settings call for two checks when you roll back self-hosted Claude Managed Agents. First, if you added TLS for the gateway since the upgrade, undo it while the new release is still running, following the rollback steps in the new archive's documentation. Second, if you turned the gateway on after the upgrade, turn it on in the old release's configuration files as well. Skipping the second check gives sandboxes their earlier network access back.